Drift away from a reference image happens when a prompt repeats in words what the image already shows, such as a woman's hair, makeup and jewelry or a sneaker's color. The prose then competes with the visual anchor, effectively telling `nano-banana-2` to "ignore the references, paint from this prose". That explanation comes from the `quickdesign` skill for Claude, whose fix is to let labels such as `@Image1` carry the person, wardrobe or product and to write only what is new. Its sample prompt opens with "Edit @Image1: change pose" and closes by keeping face, hair, makeup, jewelry and lighting unchanged from `@Image1`.